**Quick one: can I fetch our org's Messages API rate limits programmatically?**

You can. The Claude API beta reference includes List Organization Rate Limits, which lists the Messages API rate limits for your organization:

```
GET /v1/organizations/rate_limits
```

The path takes no ID. A different endpoint, List Workspace Rate Limits, handles the workspace level: `GET /v1/organizations/workspaces/{workspace_id}/rate_limits` lists the rate limits of one workspace. Choose the first when you want the organization's Messages API limits and the second when you are looking at a particular workspace.